**When I give Claude a tool through the API, it runs the function on its side, right?**

No, your code runs it. In the Claude API, a tool is a function that you define and expose: you describe what it does and what inputs it takes. Claude's part is deciding when to call it. Execution stays with your application. The exchange has three steps:

1. Claude requests a tool call.
2. Your code executes the function.
3. The result goes back to Claude, and it keeps going.

This arrangement is how Claude gets access to your systems. It can't check project management software, databases or files by itself, so tools are what connect it to external data and actions.